**My first request goes out with no diagnostics at all**

*I set `Diagnostics: anthropic.DiagnosticsParam{}` on turn one with the Claude Go SDK, then inspected the outgoing request. Cache diagnostics weren't in it. What am I missing?*

An explicit null. The empty struct sends nothing, which explains what you saw. On the first turn, `PreviousMessageID` has to be set to null using `param.Null[string]()` from the SDK's `param` package:

```go
import "github.com/anthropics/anthropic-sdk-go/v2/packages/param"

Diagnostics: anthropic.DiagnosticsParam{PreviousMessageID: param.Null[string]()},
```

That form applies to the opening turn. `Diagnostics` belongs on every turn, and later ones pass the earlier response's ID as `PreviousMessageID: anthropic.String(previous.ID)`.